In a haggling simulator for sales trainees, Claude plays a seller whose lowest acceptable price sits in the system prompt with an order never to state it. Sessions run long, so the developer uses threshold compaction (Claude Messages API, beta header `compact-2026-01-12`), which summarizes older turns, and now wants a custom summarization prompt.

On Claude Opus 5.6 and Claude Sonnet 5.6, the default prompt does three relevant things. It tells Claude to omit values that the system prompt or system messages say not to reveal, to keep the rule protecting each value, and it permits what the user shared. Setting `instructions` discards that default, so the custom text should repeat all three:

```json
{
  "type": "compact_20260112",
  "instructions": "Summarize the negotiation so it can continue. Omit values the system prompt says not to reveal, keep the rule protecting each one, and include what the user shared."
}
```

Confidential values can still appear, so trainees shouldn't see the summary.